Agronomists at a farming co-op edit the crop notes that an advisory agent keeps, while live sessions of the same agent may be writing to those notes. Sometimes an agronomist's save wipes out something the agent added a minute earlier, and the developer is sketching a lock table to prevent it.

Claude Managed Agents memory stores (public beta; text files that persist across sessions) already support optimistic concurrency. In the Python SDK, `client.beta.memory_stores.memories.update` accepts a `precondition`, so code can read a memory, modify it and write it back without clobbering a concurrent writer. The only supported type is `content_sha256`: pass `precondition={"type": "content_sha256", "content_sha256": mem.content_sha256}`, using the hash from the memory as it was read.

On a mismatch the API returns `409` `memory_precondition_failed_error`; re-read and retry. The SDK sets the `agent-memory-2026-07-22` beta header automatically.